**What did Audience Strategies say it hoped to do with Claude next?**

In Anthropic's case study, the team behind the annual "State of Electronic Music" report named two expectations. It looked forward to incorporating historical material from previous editions for longitudinal analysis, meaning a view of how the industry evolves over time. It also expected Claude to help identify gaps in its research proactively and suggest missing perspectives. Founder David Boyle described the approach as "not replacing human expertise but amplifying it." On who might benefit, he said, "Industries and communities that historically lacked resources for professional research can now tell their stories with unprecedented depth and authority."